**How many tools does the Brex integration for Claude have, and what are they called?**

The Brex listing in the Claude marketplace names ten tools:

- get_card_by_id
- get_expense_policy
- get_reimbursement_payout_date
- get_user_by_id
- get_user_myself
- list_my_cards
- list_my_expenses
- list_my_limits
- list_users
- list_users_by_name_or_email

Five of the names begin with get_ and five begin with list_. Four of them have "user" in the name, and the remaining six refer to cards, expenses, limits, expense policy and reimbursement payout dates. The integration connects Brex to Claude for automating a company's finances.